Teammates who are not yet at ease working with Claude may be helped by seeing what a colleague has already done. For that reason, Claude Cowork users are encouraged by the Claude Academy Cowork course to share their work with the team. Three things qualify: a skill the user built, a workflow with great results, and a use case the user found valuable.